The agent-development skill, one of seven skills in the plugin-dev toolkit in Anthropic's GitHub repository anthropics/claude-plugins-official, has a rule about grammatical person in system prompts. A Claude Code plugin agent is a Markdown file whose body becomes the agent's system prompt, and the skill advises writing that body in second person, with phrasing such as "You are..." and "You will...". First-person phrasing such as "I am..." and "I will..." appears on its list of things not to do.